A climbing gym's booking system has a TypeScript web backend and a Python batch job, and both should fetch the class schedules an agent produces. In each project, the installed SDK does not recognise the parameter that narrows the file list to one session.

The cause is the package version. In Claude Managed Agents (beta), a session's output files are found by filtering `files.list` with `scope_id`, and older SDK releases don't type that parameter. The minimums are:

- TypeScript: `@anthropic-ai/sdk` >= 0.88.0
- Python: `anthropic` >= 0.92.0

After upgrading, the call still has to pass the `managed-agents-2026-04-01` beta header explicitly, for example `betas: ["managed-agents-2026-04-01"]` in TypeScript. If an upgrade must wait, the agent can be asked to `read` files in `/mnt/session/outputs/` and return their contents, a stopgap that handles text only and costs output tokens.